Run after run can fail while a scheduled deployment in Claude Managed Agents (beta) remains unpaused. One cause is a deployment configured to run its sessions with async tools when a run's session is unable to use them. Since this failure does not pause anything, the remedy for a continuing streak is a deployment update that turns async tools off with `async_tools` set to `{"type": "disabled"}`. The failed runs carry the type `session_creation_rejected_error`.